`visitDefault` is the fallback method of `JsonValue.Visitor`, the Anthropic Java SDK type for handling a raw `JsonValue` according to its JSON type. Each visitor method that isn't implemented delegates to it. That includes `visitMissing`, `visitString`, `visitArray` and `visitObject`, as well as `visitNull`, `visitBoolean` and `visitNumber`. Its default behavior is to throw, so any value whose type has no override ends in an exception. `visitDefault` can itself be overridden to handle those values differently.